Paying fast mode prices to reprocess a whole conversation is avoidable in Claude Code by choosing the setting when a session begins, according to Lydia Hallie's August 14, 2026 article "Maximizing the value of your Claude Code sessions." The charge arises because the setting forms part of the prompt cache key: once it is turned on mid-conversation, the cached history no longer applies and the conversation is prefilled again at the fast mode rate. The reverse move carries no cache cost, so a user can disable fast mode later without that penalty.